# Seven Building Blocks of a Claude Code Plugin Command

A Claude Code slash command is a Markdown file with optional YAML frontmatter. The command-development skill, part of the plugin-dev plugin in the anthropics/claude-plugins-official repository, includes a file of worked commands, `examples/plugin-commands.md`. That file closes by summarizing seven common patterns for plugin commands: plugin script execution, plugin configuration loading, plugin template usage, agent invocation, skill reference, input validation and resource validation. The first five, covered below, are the ways a command draws on the rest of its plugin.

**Running a script.** Bash-execution syntax is an exclamation mark followed by a shell command in backticks. A Node.js script that the plugin provides is run like this:

```markdown
!`node ${CLAUDE_PLUGIN_ROOT}/scripts/script-name.js $1`
```

Here `${CLAUDE_PLUGIN_ROOT}` is the environment variable that gives a portable path to the plugin, and `$1` is the command's first positional argument.

**Loading files.** The `@` file-reference syntax, joined to the plugin root, pulls plugin files into the command. The first line below loads a configuration file, and the second brings in a template to use for generation:

```markdown
@${CLAUDE_PLUGIN_ROOT}/config/config-name.json
@${CLAUDE_PLUGIN_ROOT}/templates/template-name.md
```

**Calling on agents and skills.** These two patterns are written as ordinary sentences. "Launch the [agent-name] agent for [task description]." delegates a complex task to one of the plugin's agents. "Use the [skill-name] skill to ensure [requirements]." draws on one of the plugin's skills for specialized knowledge. The bracketed parts are placeholders for the author to fill in.